**A logo re-encoded on every request**

A harness runs a user's logo through its image encoder each time it builds a request, and the output can differ between runs although the picture looks the same. Re-downloading from a URL carries the same risk. On Claude API models with preserved thinking, including Claude Fable 5.2 and Opus 5.5+, the changed content is an edit to an earlier turn and invalidates the reasoning after it. The image's token cost is a separate matter and stays as it was after the fix. For stable bytes, the tool is a Files API `file_id` reference.